Having finished the Python notebook in the Claude Cookbook classification guide, Ravi, a QA engineer, wants to run the automated prompt comparison himself and turn its output into accuracy percentages.

The comparison uses Promptfoo, an open-source LLM evaluation toolkit. Ravi runs `cd ./evaluation`, follows the setup instructions in `./evaluation/README.md`, runs the evaluation and returns to the notebook. There, pandas loads `./data/results.csv` and counts "PASS" entries in each result column:

```python
import pandas as pd

promptfoo_results = pd.read_csv("./data/results.csv")
result = (
    promptfoo_results.iloc[:, 2:].astype(str).apply(lambda x: x.str.count("PASS")).sum()
    / len(promptfoo_results)
    * 100
).sort_values(ascending=False)
print(result)
```

The first two columns, label and text, are skipped. The checked-in configuration was recorded with `claude-haiku-4-5` across temperature settings. Current models do not accept `temperature`, so a run on Claude Haiku 5.5 needs those lines removed.